The transparency log (beta) is an append-only, signed record that makes Access Transparency events tamper-evident on Claude Platform. Access Transparency records human access to an organization's data by Anthropic personnel. Each event recorded after the organization's transparency log is created is also committed to that log. The organization can verify the log independently of Anthropic's serving systems.